`~/.claude/remote-settings-consent.json` stores a hash of the server-managed settings that need approval, such as hooks. The hash covers settings that you approved or that Claude Code applied without asking, and it is kept per organization or per gateway. The retention sweep doesn't remove this file, so Claude Code keeps it until you delete it.